Every request misses the Claude API prompt cache when something unique is stamped near the start of the prompt, since caching is a prefix match and one changed byte invalidates all that follows. A tracing label is a typical culprit:

```python
system = f"Trace: {uuid4()}\n{instructions}"  # unique on each call
```

JavaScript's `crypto.randomUUID()` and any request ID placed early do the same damage. So does a timestamp in the system prompt, whether it comes from `Date.now()`, `time.time()` or `datetime.now()`.